**`sshConfigs` on devices with a locally applied Claude Desktop configuration**

`sshConfigs`, the key for ready-made SSH connections in Claude Desktop, should be added to Claude Code's managed settings on any device where the user applied the Claude Desktop configuration locally. Placing it in Claude Desktop's own profile, registry policy or Linux file on such a device has a side effect: the app no longer reads the configuration that the user applied.